**Is it safe to treat Security posture activity values as a closed enum?**

*I'm a strict-schema person: validate `control`, `action` and `status`, reject the rest, and tag automation by service name.*

No on both counts, because new values can appear in any of these Compliance API Activity Feed fields. Keep an activity even when no rule lists its `control`, `action`, or `status` value. A new `action` value can record an acceptance, so rejecting it could remove the very activity that a rule on `status == "accepted_risk"` should catch.

For automation, don't rely on the value of `actor.service`. Identify automatic changes by `actor.type`, as Anthropic's sample Security posture rules do with `actor.type != "system_actor"`.